The SDK tool runner for the Claude API is beta, and its control points are per-turn hooks. Several kinds of project fall outside those bounds. A team may not want to depend on a beta. An application may need its own transport, or a request shape that the SDK has no way to build. Another may need per-token streaming in a language whose runner doesn't support it, or may weave other tasks between turns. In each case the developer wants the whole loop in hand, and the fitting choice is a manual agentic loop.